A developer who wants to leave a tuning loop running on a Claude-powered app needs grounds for trusting it. Those grounds come from agreeing up front on what may be edited, how edits get reviewed and how rounds will proceed. Without that trust, the developer ends up looking in every twenty minutes. Eval hill-climbing (repeatedly changing the app and rescoring it on one fixed eval) therefore presents a plan unprompted and holds off on all file edits until that plan has received an unambiguous yes.